# Questions and answers: working with teammates in Claude Code

Agent teams are an experimental Claude Code feature, disabled until `CLAUDE_CODE_EXPERIMENTAL_AGENT_TEAMS` is set to `1`.

**What do the lead and the teammates each do?**
A team consists of multiple Claude Code instances. The lead session assigns tasks, coordinates the work and pulls the results together. Teammates carry out their work independently, in separate context windows, and communicate with each other directly.

**Must every instruction go through the lead?**
No. You can talk to any teammate yourself. The lead's terminal lists teammates in the agent panel below the prompt input. Move between them with the up and down arrows, and press Enter to open the selected teammate's transcript and message it.

**What does Escape do?**
That depends on where you are. In the panel it clears the selection. While a teammate's transcript is open, it interrupts the turn that teammate is taking.

**Five teammates are idle. Why do only three have their own rows?**
Once more than three are idle at the same time, the panel folds the remainder into a single row, here labeled `2 idle agents`. Selecting it and pressing Enter reveals the folded rows, and Esc folds them again. A teammate that is working, or whose transcript you are viewing, is not folded.

**Why are there teammates when nobody asked for a team?**
Enabling the feature changes ordinary delegation. Claude may name a subagent (a worker that normally reports back to the main agent) on its own initiative, and while agent teams are enabled, a subagent Claude names launches as a teammate in an interactive session.